**How far does a moved block go with Anthropic resources?**

*Long-time Terraform user. I plan to rename some resource addresses and also turn one `anthropic_workspace` into an `anthropic_beta_workspace`. Can `moved` blocks handle the whole job?*

Only the address changes. With the Anthropic Terraform provider, a `moved` block changes a resource's address without archiving the resource, so it suits your renames.

It can't change a resource's type. If you try, the plan stops with `Unable to Move Resource State`.

Going from `anthropic_workspace` to `anthropic_beta_workspace` is a type change, so it has its own procedure. Follow the steps on the `anthropic_beta_workspace` reference page in the Terraform Registry, under `anthropics/anthropic`.